**Common `tools` combinations for Claude Agent SDK subagents**

The `tools` field of a subagent definition limits what that separate agent instance can do, and two combinations cover common jobs in the Claude Agent SDK. `Bash`, `Read`, `Grep` is the test execution set, which lets the subagent run commands and analyze their output. `Read`, `Edit`, `Write`, `Grep`, `Glob` is the code modification set, which gives full read/write access without command execution.

```python
# Test execution
tools=["Bash", "Read", "Grep"]

# Code modification
tools=["Read", "Edit", "Write", "Grep", "Glob"]
```

With `memory` enabled, a subagent additionally gets Read, Write, and Edit.